**Q: How do I connect our GitLab server to Claude for plugin sync? We may rename the host next quarter, so can I edit it afterwards?**

You can't; the hostname is fixed once saved. After a rename, delete the configuration and add a new one. To create a GitLab configuration for organization plugin marketplace sync (beta, Claude Team and Enterprise plans, Owner or Primary Owner role), find GitLab and click "Connect," or "Add instance" if your organization already has one. Fill in a display name, the hostname, the access token, and the CA certificate if a self-managed instance uses a private CA. Clicking "Add configuration" runs a connection test immediately, and "Test connection" in the configuration's menu repeats it. Optionally, enter a Project path such as `platform/claude-plugins` and click "Test sync access" to confirm the token can read the project.